Commuters tap short questions into a train-station kiosk, such as which platform serves the airport line. Judging that these need no deliberation, the kiosk's developer tells Claude Sonnet 5.6 to skip reasoning and gets a 400 back. A tiny token allowance for reasoning fails the same way.

Both errors are expected. On Claude Opus 5.6, Claude Sonnet 5.6 and Claude Opus 5.5, thinking is always on. The Claude API rejects `"thinking": {"type": "disabled"}` with a 400 at every effort level on these three models, and it rejects a thinking budget (`budget_tokens`) too.

The fix is to delete the `thinking` field from the Messages API body or to send `"thinking": {"type": "adaptive"}`; the two are equivalent. To influence how deeply Claude Sonnet 5.6 thinks, the developer sets `output_config.effort`, which defaults to `medium` on these models.